A private equity analyst uploads a spreadsheet in which one company's margin reads 7.5%. She has seen decks where a figure turns into 8% on the summary slide and 7.52% in the appendix, and she wants none of that.

Claude, working from the competitive-analysis skill in the Market Researcher plugin of Anthropic's financial-services repository, is told to run data consistency checks before it finishes the competitive landscape deck. It confirms that values from the source file were extracted directly and not recalculated. It confirms that the same metric shows the same value on every slide where it appears. It also confirms that decimal precision matches the source. Applied to her file, the margin should read 7.5% on the profile slide, on the comparison slide and anywhere else it is shown.